**`toolset_name` values: `browser` and `computer`**

`toolset_name` travels on every call Claude makes to an SDK toolset, and it holds either `browser` or `computer`. The tool runner, the SDK helper that runs the agentic loop, reads it to pick the right instance. That makes a combined request possible: put a browser toolset instance and a computer toolset instance side by side in `tools`, and Claude can, for example, copy a page's heading into an open text editor. Both toolsets are in beta in the Python and TypeScript SDKs.

```python
tools=[browser, desktop]
```